**When the managed servers don't show up**

An administrator deploys `managed-mcp.json`, runs `claude mcp list` on a managed machine, and finds none of the file's MCP servers in the output. This is one of the results that signals a problem with the deployment. The remedy has two steps in order: repair the errors reported for the enterprise config, then ask the user to restart Claude Code. Those errors are listed under the heading `MCP config diagnostics`.